**The `ending_date` parameter of Get Plugin Usage**

`ending_date` closes a date range on `GET /v1/organizations/analytics/plugins` (Claude API, beta). It is a UTC date in YYYY-MM-DD format, it is exclusive, and it is valid only alongside `starting_date`. It can be no later than today and no more than 366 days after `starting_date`. Leaving it out means today; that default is resolved once, when the first page is served, and reused for every later page of the sequence.

```
GET /v1/organizations/analytics/plugins?starting_date=2026-01-01&ending_date=2026-02-01
```